**My script catches a Claude refusal and resends the request to another model. Done, right?**

One step is missing. A retry written in your own code has three parts: detect the refusal, send the request to a second model, and then keep the conversation on that second model for the turns that follow.

For the resend, set `model` to the second model's ID on your platform. A retry with no credit token can go to any model, while a retry that redeems fallback credit needs a permitted fallback model of the one that you requested. The second model validates the retry like any other request, so check model-dependent fields. For example, Claude Haiku 5.5 accepts forced tool use, and Claude Sonnet 5.5 rejects it.